`log.Println()` defaults to standard error (stderr), which makes it a recommended way to log from a STDIO-based Model Context Protocol (MCP) server written in Go. A logging library that writes to stderr or to files is an equally valid choice. Both keep log text away from stdout, where it would corrupt the server's JSON-RPC messages. The swap from the unsafe call looks like this:

```go
// Bad (STDIO)
fmt.Println("Processing request")

// Good (STDIO)
log.Println("Processing request") // defaults to stderr
```